**Timeline: generative AI use in legal departments, 2023 to 2026**

Anthropic's guide "Claude for the legal industry" draws its adoption figures from the 2026 FTI Consulting / Relativity General Counsel Report. Arranged in order, they show how quickly generative AI (gen AI) spread through in-house legal work.

- **2023:** Gen AI use among CLOs (chief legal officers) stood at 20%.
- **The year before the 2026 report:** The share of general counsel reporting gen AI use within their teams was 44%.
- **The 2026 report:** That share reached 87%.

The guide cites the numbers as two comparisons. The year-over-year one runs from 44% to 87% of general counsel. The longer-term one, which Anthropic calls "even sharper," tracks CLO gen AI use climbing from 20% in 2023 to 87% in the 2026 report.

Beyond counting adopters, the same research identified what legal departments do with the technology. Three use cases came out on top:

| Rank | Use case | Figure |
|---|---|---|
| 1 | Summarization | 83% |
| 2 | Contract clause identification | 63% |
| 3 | Transcription | 53% |

All of these percentages come from the FTI Consulting / Relativity research rather than from Anthropic, and they concern generative AI in general rather than Claude in particular. Summarization led contract clause identification by 20 points and transcription by 30.